Whether an organization can upload Plugin versions through an API call depends on what kind of organization it is. A Claude Platform (Claude Console) organization cannot, and neither can an organization with HIPAA readiness switched on. A Claude Enterprise organization without HIPAA readiness can. That rule covers the whole Claude Plugins API, including its Create Plugin Version call at `POST /v1/organizations/plugins/{plugin_id}/versions`.